A market analyst named Priya asks her Python script, "What are the top AI startups?" and gets a good list. Her next call, "How are they funded?", comes back confused, because the agent has no idea which startups she means. Both calls went through the Claude Agent SDK's `query()` function, and every `query()` call is an independent, stateless session.

The SDK's `ClaudeSDKClient` is built for her case. Opened as an async context manager, it keeps conversation state across several queries, so each `receive_response()` call builds on what came earlier:

```python
from claude_agent_sdk import ClaudeAgentOptions, ClaudeSDKClient

async with ClaudeSDKClient(
    options=ClaudeAgentOptions(model="claude-opus-5-5", allowed_tools=["WebSearch"], setting_sources=[])
) as research_agent:
    await research_agent.query("What are the top AI startups?")
    async for msg in research_agent.receive_response():
        print(msg)
    await research_agent.query("How are they funded?")
    async for msg in research_agent.receive_response():
        print(msg)
```

For unrelated one-off questions that should start fresh, `query()` remains the right choice.